Your client may be holding an unanswered call from a workflow thread when that thread gets shut down. In a Claude Managed Agents (beta) session, such a pending call no longer counts: it is void. The shutdown can come at the end of the dynamic workflow run, or sooner if the server decides to archive the thread before then. Either way, a thread that was mid-execution or awaiting the client is stopped by the server ahead of being archived, and the archived thread carries the status `terminated`.